The **Account** filter on the Claude Console's **Usage** page lists, by its ID (`svac_...`), the service account that Anthropic creates and manages for Claude Managed Agents (beta) sessions in a workspace. The same account's usage carries a different label when the page is grouped by key: with **Group by** set to **API key**, it appears as **Managed Agents**.